**Q: Counting tokens doesn't bill anyone, so surely account or spend problems can't make it fail?**

They can. Counting tokens bills nobody, yet the Claude API's beta `POST /v1/messages/count_tokens` endpoint can still return organization-related error codes, spread over three HTTP statuses. Status 400 covers `organization_on_hold`, `organization_url_fetch_disabled` and `claude_code_key_creator_not_member`. Status 403 accompanies `organization_media_urls_disabled`. Status 429 accompanies `enforced_spend_limit_reached`. You find the code as the value of `error.details.error_code` in the response body. Note that the two URL-related codes differ in status: `organization_url_fetch_disabled` is a 400, while `organization_media_urls_disabled` is a 403.